**I heard Anthropic started merging far more pull requests and its revert rate went up as the price. True?**

No, Anthropic reports the opposite. In its description of the November 18, 2026 webinar "How the Claude Code team does code review," Anthropic says it cut its revert rate by more than 40% even as merged pull requests more than doubled. A revert is the undoing of a change that was already merged. The description ties the result to how the review work was divided: most of the reading moved to machines, and human attention was focused where the risk is. These figures are Anthropic's own claims about its process.